**Looking for the question the agent asked**

While debugging a CAD-scripting agent, an engineer sees guidance arriving from a second model but can't find the outgoing request. The session stream shows no tool call and no sent message.

That is how the advisor works in Claude Managed Agents (beta). The advisor is a model the primary thread consults mid-turn, and the platform composes the consultation input, so the agent doesn't send it. A consultation emits no `agent.tool_use` events, and no `agent.thread_message_sent` event appears on the session's event stream. The advisor is sent the primary thread's conversation so far.

One place does show a sent message. Listing the own events of the advisor thread, named `anthropic.advisor`, shows an `agent.thread_message_sent` event, and it holds the advice rather than a question. On the session stream, the advice is the `agent.thread_message_received` event. Advisor models are not available on Amazon Bedrock.